Wen's research tool runs Claude API sessions that contain several threads, and her log records only what happens to a session as a whole. When a colleague asks whether one particular thread has started, gone quiet or ended, she has nothing to show.

The Claude API's beta webhooks have a separate group of event data types for session threads, and there are three of them:

- `BetaWebhookSessionThreadCreatedEventData`, for a thread being created
- `BetaWebhookSessionThreadIdledEventData`, for a thread that idled
- `BetaWebhookSessionThreadTerminatedEventData`, for a thread that terminated

Wen adds a branch for each of these three to her webhook handler and writes them to a per-thread log. They are distinct from similarly named session types such as `BetaWebhookSessionCreatedEventData` and `BetaWebhookSessionIdledEventData`, so code that matches only those session types does not cover threads.